The cowork-plugin-customizer skill, part of the `cowork-plugin-management` folder in Anthropic's knowledge-work-plugins repository, sets a rule for Phase 3 (Complete Todo Items) about when to ask questions. If the user's free-form input from Phase 0 or the knowledge MCPs searched in Phase 1 (company-internal chat, document and email sources) gave a clear answer, Claude is told to apply the change directly without confirmation. In every other case it should ask through the AskUserQuestion tool. The skill warns against assuming that "industry standard" defaults are correct.